Moving a résumé-feedback tool to Claude Models on Google Cloud (Anthropic managed) left its developer with a reporting script that assumes an Admin API key and fetches both tokens and spending from the legacy Usage and Cost API.

Several assumptions change on this platform. Of that API's endpoints, only the usage endpoint (`/v1/organizations/usage_report/messages`) is available. The script must call it through the organization-level base URL and authenticate with Google Cloud credentials instead of an Admin API key. The identity making the call needs a suitable IAM role, and `roles/claude.admin` is the only predefined role that allows it.

The spending half of the script has to move, because `/v1/organizations/cost_report` isn't offered here. Cost data comes from the Usage and Cost Analytics API, which is in beta, or from the **Cost** page in the Claude Console.